A coworking-space booking company needs to invite three new hires to its Claude Console organization from a script. The admin running it has only a key, and by default this sensitive Admin API action requires an access token with the `org:admin` scope.

The latest version of the `ant` CLI can issue that token to a user with the admin role. These commands alter environment variables, so she runs them in a shell kept for administration:

```bash
ant profile list

unset ANTHROPIC_API_KEY

ant auth login --profile admin --admin
export ANTHROPIC_AUTH_TOKEN=$(ant auth print-credentials \
  --profile admin --access-token)
```

The first command marks the active profile with an asterisk, and she notes it in order to switch back afterward. The `unset` line is essential: as long as `ANTHROPIC_API_KEY` is set, the SDK and the CLI use the key and ignore the token. The login uses a separate `admin` profile, which also becomes the CLI's active profile in her other shells.